Scribe MCP, the Claude marketplace listing that links Claude to Scribe, includes five tools whose names refer to documents:

- `search_documents`
- `list_all_documents`
- `read_document`
- `show_document`
- `update_document_sharing`

These tools sit alongside others in Scribe MCP that deal with activity, teams and feedback. Claude sees only the documents that the user's existing Scribe permissions make visible.